Switching off web fetching and web search while leaving the toolset enabled by default is a per-tool setting in Claude Managed Agents (beta). Each of the two tools is listed by name with `enabled: false` in the `configs` array of the `agent_toolset_20260401` entry, and the toolset-wide default goes in `default_config`. Set either web tool to `enabled: true` only when the job as described needs the web. The `auto` policy in this TypeScript example lets calls pause for approval; unattended runs should answer `deny`, and blanket `allow` answers are never appropriate.

```typescript
tools: [
  {
    type: "agent_toolset_20260401",
    default_config: { enabled: true, permission_policy: { type: "auto" } },
    configs: [
      { name: "web_fetch", enabled: false },
      { name: "web_search", enabled: false },
    ],
  },
],
```